**Q: My draft says the goal is "high adoption," and I suspect that's too loose. What does Anthropic's write-spec skill expect a target to look like?**

The `write-spec` skill in the product-management plugin uses that very phrase as the thing to avoid, preferring a specific target such as "50% adoption within 30 days". It says to base targets on comparable features, industry benchmarks or explicit hypotheses, and to set both a "success" threshold and a "stretch" target. The measurement method should be defined too: what tool, what query and what time window. Lastly, the spec should say when the result will be evaluated, with 1 week, 1 month and 1 quarter post-launch as the points it names.